Steps 3 and 4 of the Claude Platform setup for offering Enterprise Frontier Safeguards (EFS) to customers are connecting the bucket and creating the workspace that has EFS on. Both depend on who holds the encryption key and the storage bucket, a decision called the company's path. The path must be chosen before setup starts. When every customer holds its own key and bucket, the company skips these two steps entirely.